**Which ID goes where: a Ruby reference for Claude Managed Agents calls**

Several Managed Agents methods in the Anthropic Ruby SDK accept an object ID, and they do not all take it in the same position. All of them live under the `client.beta` namespace. A session is one run of an agent, an environment is the configured place where sessions run, and a resource is something attached to a session, such as a file.

| Goal | Positional argument | Keywords |
|---|---|---|
| Fetch one environment | environment ID | none |
| Delete a session | session ID | none |
| Attach a file to an open session | session ID | `type:`, `file_id:` |
| Detach a resource | resource ID | `session_id:` |
| List a session's files | none | `scope_id:`, `betas:` |

```ruby
env = client.beta.environments.retrieve(environment.id)
resource = client.beta.sessions.resources.add(session.id, type: "file", file_id: file.id)
client.beta.sessions.resources.delete(resource.id, session_id: session.id)
files = client.beta.files.list(scope_id: "sesn_abc123", betas: ["managed-agents-2026-04-01"])
client.beta.sessions.delete(session.id)
```

The attach and detach pair deserves the closest look. `resources.add` leads with the session ID, while `resources.delete` leads with the resource ID and moves the session into a keyword. The resource that `add` returns carries its own ID with the prefix `sesrsc_`, such as `"sesrsc_01ABC..."`, and that value is what the detach call expects first.

File listing uses yet another name for the session. The session ID travels as `scope_id`, and the call also passes the `managed-agents-2026-04-01` beta in `betas`.

When the environment ID is not at hand, `client.beta.environments.list` takes no ID at all and returns the environments.